**The Flexport plugin in the Claude marketplace**

Flexport has a plugin listing in the Claude marketplace, at claude.com/marketplace/plugins/flexport. The page carries an "Add to Claude" option and sits under the tagline "Make global trade so easy that there will be more of it."

The listing describes the plugin's purpose in one sentence: "Flexport helps users search logistics reference data, track and browse shipments, review quote requests and pricing, request rates, and create freight bookings through Anthropic." That sentence names five activities. Three of them concern finding or viewing information: searching reference data, tracking and browsing shipments, and reviewing quote requests and pricing. The remaining two are worded as actions that the user initiates, namely requesting rates and creating freight bookings.

Below the description, the listing names 16 tools, each given as an identifier in lowercase words joined by underscores. Two of those 16 are booking tools, and they match the last activity in the description:

- `rates_instant_book`
- `rates_book_without_rate`

Both booking tools begin with the prefix `rates_`, which they share with the plugin's quote and pricing tools. A reader scanning the Flexport tool list for freight booking should therefore look among the `rates_` names, since the list has no separate prefix for bookings. The word "book" falls at the end of `rates_instant_book` and directly after the prefix in `rates_book_without_rate`.